A calendar assistant on Claude Fable 5.2 pulls its tools from a scheduling connector. After a dropped connection the connector comes back with reworded tool descriptions, and the app overwrites `tools` with the new list. Earlier reasoning then fails preserved thinking, the Claude API check that signs each `thinking` block against the system prompt, the tool set and prior messages.

The developer looks to the `mid-conversation-tool-changes-2026-07-01` beta, hoping to announce the reworded tool with `tool_addition`. That doesn't fit: `tool_addition` works by reference, so it cannot express "the same tool, now with a different description". A connector whose tool list changes on reconnect likewise has no natural append-only form under this beta.

Where the `inline-tools-2026-09-15` beta is available, the changed definition can be sent by value. Otherwise the recommendation is to freeze each tool's text for the life of the conversation and replay it.